**Q: A cap of zero means "no cap," right? I skip those people when I look for Claude Enterprise members close to their limit.**

That reading is backward. In rows from the Spend Limits API endpoint `GET /v1/organizations/spend_limits/effective`, the cap is the `amount` field, returned alongside `period_to_date_spend`. Two values have special meanings:

- `null` means unlimited.
- `"0"` means included usage only.

The members with no cap are therefore the `null` ones. Someone whose `amount` is `"0"` should be counted as already at-limit, so a report on members near their cap needs to flag them instead of skipping them. Reading these rows takes an Enterprise Admin API key with the `read:spend_limits` scope.